After a morning on one client's financing, an associate at a small firm has to turn to a different client's deal and wants the assistant working in the right file. In the corporate-legal plugin of Anthropic's claude-for-legal repository, he changes the active matter by giving its slug, the matter's short hyphenated name:

```
/corporate-legal:matter-workspace switch zenith-renewal
```

Claude is instructed to first confirm that `matters/<slug>/matter.md` exists. If it doesn't, Claude offers `/corporate-legal:matter-workspace new <slug>` instead. If it does, Claude edits the `Active matter:` line in the practice-level CLAUDE.md, the plugin's practice profile, to read `Active matter: <slug>`. That line is the single source of truth, with no separate state file. Last, Claude shows the `matter.md` summary so the associate can confirm he is on the right matter.